A brewery's Java backend connects an agent to two outside tool servers, one for keg tracking and one for distributor orders. The developer wants different approval rules for each and wonders how a rule knows which server it belongs to.

Claude Managed Agents (beta) links them by name. Each `mcp_toolset` entry, which carries the permission policy for one MCP server's tools, has an `mcp_server_name` that must equal the `name` of a server in the `mcp_servers` array. If the keg server is named `kegs`, its toolset entry says `kegs`.

Spellings differ by SDK:

| SDK | Toolset field | Server array | Server name |
| --- | --- | --- | --- |
| Python | `mcp_server_name` | `mcp_servers` | `name` |
| Java, PHP | `mcpServerName` | `mcpServers` | `name` |
| C# | `McpServerName` | `McpServers` | `Name` |
| Go | `MCPServerName` | `MCPServers` | `Name` |